**Does listing run history use a different beta flag than creating deployments?**

*I see two namespaces in the SDK, `client.beta.deployments` and `client.beta.deployment_runs`. Two flags as well?*

One flag covers both. The two namespaces belong to scheduled deployments in Claude Managed Agents, the beta feature that runs an agent on a recurring cron schedule, and it is gated by `managed-agents-2026-04-01`. When you call anything under `client.beta.deployments.*` or `client.beta.deployment_runs.*`, the SDK attaches that header for you, so your code needs no extra header handling. With curl no SDK is involved, and the request has to carry the header explicitly:

```bash
-H "anthropic-beta: managed-agents-2026-04-01"
```